**Three colleagues, three ways to get the update**

A small research group is told to bring Claude Desktop up to date. Elena has a personal Mac, Sam installed the app on Windows from the Microsoft Store, and Yuki's company-issued Windows laptop shows no update item in any menu.

Elena selects **Claude > Check for Updates…**, the macOS path. On Windows the equivalent is **Help > Check for Updates…**. Sam's case is an exception to that Windows path: a Microsoft Store install is updated in the Store.

Yuki's missing menu item has an explanation. When an organization turns off auto-updates for Claude Desktop, **Check for Updates…** is hidden. In that case the update comes from the organization, so Yuki should ask her administrator for it.